**What an MCP client is built for**

An MCP client is the side of the Model Context Protocol (MCP) that connects to MCP servers. A developer writes one in order to reach existing third-party MCP servers. In this situation the server side is already supplied by someone else, which matches the usual pattern in real-world projects: a developer typically implements the client or the server, not both.